**"revoked" in a linked billing `error.message`**

The word "revoked" in the `error.message` of a 401 `authentication_error` isn't proof that a customer's connection has ended. In Claude Platform linked billing (beta), a connection is the record that ties a customer's Claude organization to one of your user profiles. Refreshing the customer's OAuth tokens also revokes the earlier access token, so a Claude API request that still carries the old token can see the same word. Try the customer's newest access token.